An associate working on the sale of a regional coffee roaster has two names on his desk: another roaster, and a tea company that sells no coffee. He needs to explain why each might want the business.

The buyer-list skill in the Investment Banking plugin of Anthropic's anthropics/financial-services repository sorts strategic acquirers into four categories: direct competitors, adjacent players, vertical integrators and platform builders. The other roaster belongs with the direct competitors, which are companies in the same space that would gain market share. Their rationale is revenue synergies, eliminating a competitor, and scale. The tea company belongs with the adjacent players, which are companies in adjacent markets that could expand into the target's space. Their rationale is product extension, cross-sell and new market entry.